# Lifecycle timeline of a Terraform-managed Anthropic workspace

This sequence follows an `anthropic_workspace` resource in the Anthropic Terraform provider (public beta) from declaration to archiving.

**1. Declaration.** The resource is written with a name and, optionally, a color and tags. The values below are samples.

```terraform
resource "anthropic_workspace" "example_workspace" {
  name          = "Workspace Name"
  display_color = "#6C5BB9"
  tags = {
    env  = "prod"
    team = "platform"
  }
}
```

The hex code in `display_color` represents the Workspace in the Anthropic Console. Tags are string pairs defined by the user, and their keys may not start with `anthropic`.

**2. Creation or import.** Since the configuration omits `data_residency`, the defaults are `workspace_geo: "us"`, `allowed_inference_geos: "unrestricted"` and `default_inference_geo: "global"`. If the workspace exists already, it is imported under the resource's name instead:

```shell
terraform import anthropic_workspace.example_workspace '<workspace_id>'
```

**3. Active use.** The read-only attributes describe the workspace: `id`, `compartment_id` (its encryption compartment) and `created_at`, an RFC 3339 datetime string. During this stage `archived_at` is `null`.

**4. Edits.** A `data_residency` argument that was added and is later taken out of the configuration leaves the current value in place.

**5. Unlocking.** `deletion_protection` defaults to `true`, and Terraform refuses to destroy or replace the workspace while it has that value. The flag must be set to `false` in an apply of its own, ahead of the removal.

**6. Archiving.** Destroying or replacing the resource archives the workspace. For an archived Workspace, `archived_at` holds an RFC 3339 datetime string indicating when it was archived.